Marta, a research assistant, had spent an afternoon setting up MCP servers in Claude Desktop. MCP servers are programs that connect to Claude through the open MCP standard. When she began using Claude Code in the terminal for her analysis scripts, she wanted the same servers there, and she started retyping each one's details from one window into the other.

The retyping was unnecessary as of Claude Code 0.2.36, released on April 2, 2025. That version added a command that imported MCP servers from Claude Desktop:

```
claude mcp add-from-claude-desktop
```

The direction was from Claude Desktop into Claude Code, which matched her case, since the servers already existed in the desktop app. For a server defined as JSON text instead, the same release offered `claude mcp add-json <n> <json>`.